# Questions about the wait tool's effect on a request

With async tools on the Claude Messages API, your application answers a slow custom tool call with `status: "running"` and sends the outcome later as a late result. You must also declare the wait tool in `tools`. Claude calls it when it has nothing else to do or say, and your application answers that call.

**Does `tool_choice` see the wait tool?**
Yes, it counts as one of the request's tools. A `tool_choice` of `any` may land on it, and a `tool_choice` of `tool` may name it. Forced tool use with async tools depends on the model and the thinking setting allowing it.

**Can I add it in the middle of a cached conversation?**
Adding it modifies `tools`, which invalidates the prompt cache, so declare it on the first request. Late results are usually harmless to the cache because they go at the end of `messages`. A late result can still invalidate the cache from the previous result on when it follows an empty or omitted response. Directly after a response ending at a `compaction` block, it can do so from the call's latest result before the block.

**Does it show up in token counts?**
It does. Token counting uses the same rules as a Messages request, and the wait tool is part of the total, along with the text that the API adds to results.

**With the wait tool declared, will Claude always wait for a call to finish?**
No. Claude can end its turn while a call runs, and that doesn't end the work. This matters with structured outputs, where valid JSON can arrive before the job is done. Either include a field in the schema that reports whether the work has finished, or check your own record of running calls before accepting the JSON as final.